**Q: If vague plans let a coding agent guess, I figure CodeRabbit concluded that the most detailed plan is always the best one. Yes?**

No, CodeRabbit found failures at both ends. Plans that were too granular went stale the moment the codebase shifted. Plans that were too high-level left room for the agent to fill in assumptions, which was the original problem that its Claude-based planning layer was meant to solve. "We didn't realize what the right level of detail was going to be for that plan," said David Loker, CodeRabbit's VP of AI, in Anthropic's May 27, 2026 article. Finding the working level of abstraction took iteration, which the team's eval harness for plan quality made possible.